A developer at a property management company sends Claude a request to open a tenant portal and read the maintenance queue. The response asks for `navigate`, but no page ever loads, and she wonders which remote browser was supposed to fetch it.

There is no remote browser. With the browser use tool on Claude Platform (`browser_toolset_20260801`), nothing runs on Anthropic's side. Her application runs every call against its own browser automation. The piece she is missing is the executor: the part of the application that drives the browser and produces tool results.

Her executor reads each `tool_use` block in Claude's response, performs the named action such as `navigate` or `read_page` in a browser she operates, and produces the outcome. The application then returns one `tool_result` for each block in its next Messages API request, echoing `"toolset_name": "browser"`.